An infinite run is what happens in Claude Code's Ralph Loop plugin when no `--max-iterations` limit is set and Claude never outputs the tag that marks completion. The stop hook that intercepts each exit attempt is searching for that one specific tag, and plain completion of the work does not replace it. The signal is a `<promise>` tag wrapped around a phrase, which the plugin calls a completion promise:

```
<promise>TASK COMPLETE</promise>
```